**Q: I'm copying the Claude Cookbook memory notebook into my real app. It wipes memory at the start, so I should keep that line as standard initialization, correct?**

A: Think carefully before you keep it, because that line exists for the demo. The Python notebook deletes all memory files through its `MemoryToolHandler`, the client-side handler for Claude's memory tool:

```python
from memory_tool import MemoryToolHandler

memory = MemoryToolHandler(base_path="./demo_memory")
memory.clear_all_memory()
```

Starting from a clean slate lets you run the notebook multiple times and see consistent results. In production, `clear_all_memory()` permanently removes the patterns that Claude has learned and written down. Two alternatives are suggested for real applications: delete memory files selectively, or organize memory into project-specific directories.